A WhatsApp Business API number connected to TimelinesAI must be in place before a TimelinesAI WhatsApp inbox can be managed from Claude with IniTech Software's plugin. Anyone who lacks a number can get one set up in TimelinesAI itself. The plugin carrying this requirement is Business API Inbox for WhatsApp, listed in the Claude marketplace.